Elena wants a script to run at one precise point: after Claude's current group of tool calls has finished, but before Claude gets to see the results and decide what comes next. Her workaround is a counter file that tries to guess when the last call is done.

Claude Code provides the `PostToolBatch` hook event for that point. A hook is a handler that Claude Code executes automatically during a session, and `PostToolBatch` runs a single time once every tool call in a batch has resolved, before Claude Code sends its next request to the model.

The event has no matcher, so Elena cannot restrict it to certain tools in the configuration as she would for `PostToolUseFailure`. If she cares only about some batches, her script can examine the `tool_calls` array in its input, which describes each call in the batch.